For `deletion_protection`, the value that counts is the one recorded in Terraform state. The provider doesn't take it from your configuration when it evaluates the removal of a Claude Tag channel. As a result, one apply can't switch the protection off and remove the channel together. Apply the change on its own so that state records it:

```hcl
deletion_protection = false
```

Remove the channel in a later apply. The Claude Tag API is beta and available to Claude Enterprise organizations only.